**How to Assemble the Review Memo in the commercial-legal Plugin**

Step 6 of the vendor-agreement-review skill, in Anthropic's claude-for-legal repository, tells Claude how to turn its review of a vendor contract into a memo.

**1. Prepend the work-product header.** Take it from the `## Outputs` section of `~/.claude/plugins/config/claude-for-legal/commercial-legal/CLAUDE.md`. The header differs by user role, which is recorded under `## Who's using this`.

**2. Fill in the opening block.**

```markdown
[WORK-PRODUCT HEADER — per plugin config ## Outputs]

# Vendor Agreement Review: [Counterparty] [Agreement Type]

**Reviewed:** [date]
**Contract value:** $[amount] / [term]
**Our role:** Customer

---

## Bottom line

[Two sentences. Can we sign this? What has to change first?]

**Issues (legal risk):** [N]🔴 [N]🟠 [N]🟡 [N]🟢
**Issues (business friction):** [N]🔴 [N]🟠 [N]🟡 [N]🟢

**Approval needed from:** [name]
```

The Bottom line is limited to two sentences on whether the agreement can be signed and what must change first. Severity is then tallied twice, once for legal risk and once for business friction, and the approver is named.

**3. Complete the remaining sections in order.** They are Deal-breaker check (✅ Clear or ⛔ Present), Issues by severity (grouped Critical → Low), Favorable terms, Missing provisions, Approval routing and Redline package. The last is filled only if requested, and it consolidates markup-ready language for all proposed changes.

**4. Handle the memo according to its status.** The memo and the underlying agreement may be privileged, confidential or both, and the output inherits that status. Share it only within the privilege circle, the group that can receive it without waiving protection. Mark it and store it where privileged materials live. Remove the work-product header before any external delivery, such as counterparty redlines or stakeholder summaries.